# Troubleshooting: the personal profile in the email-agent demo looks empty

**Applies to:** the `email-agent` demo in `anthropics/claude-agent-sdk-demos`, the repository of Claude Agent SDK demos.

**Symptom.** A developer browsing the demo opens `email-agent/agent/data/PROFILE.MD` expecting details about a person and finds one line:

```markdown
# Personal Profile - Ask the agent to fill this out
```

Nothing follows the heading. There are no fields, sample entries or further paragraphs.

**Cause.** The repository ships the file in this state. `PROFILE.MD` is the demo's personal profile, and it starts out as a title alone. A copy that matches the line above is complete and has not been truncated or damaged.

**Resolution.** The second half of the heading gives the next step, which is to ask the agent to fill out the profile. The user makes the request, and the agent supplies the content.

**Checks before reporting a problem.**

1. Confirm the location. The profile is inside the `email-agent` folder, under `agent`, then `data`.
2. Confirm the spelling. The name is in capitals, extension included: `PROFILE.MD`.
3. Compare the contents with the heading shown above. A match means the file is still in its original, unfilled state.